The intake run by the demand-intake skill, in the litigation-legal plugin of Anthropic's claude-for-legal repository, is adaptive. Eight core questions come up every time. A further strategic block of questions is added when the demand is material or when the user passes `--full`. That flag makes the skill run the complete intake regardless of its materiality heuristics, the rules of thumb that otherwise decide whether the strategic block is asked.